**Q: I think Email Agent Demo actions can write into the chat conversation itself as well as show notifications. True?**

True. In Anthropic's Email Agent Demo, an action's `ActionContext` has three session messaging methods that inject messages into the chat: `context.addUserMessage`, `context.addAssistantMessage` and `context.addSystemMessage`. Notifications use a different method, `context.notify`, which takes the text and an options object. Its `priority` is `"high"`, `"normal"` or `"low"`, and its `type` is `"info"`, `"success"`, `"warning"` or `"error"`.

```typescript
context.addUserMessage("User said this");
context.addAssistantMessage("Assistant responds");
context.addSystemMessage("System notification");

context.notify("Operation completed", {
  priority: "normal",
  type: "success"
});
```